**Can a subagent see what the user told the coordinator?**

*They're all in the same session, so I figured everyone reads the same chat. My Claude Managed Agents helper acts like it never saw the conversation.*

That is how it is designed. In a Managed Agents multiagent session (beta), the coordinator and its subagents have the container and the filesystem in common, and context is kept apart. Every agent runs in its own thread, an isolated event stream with a conversation history that belongs to that agent alone. A subagent can open a file the coordinator saved, since both work on one filesystem, yet it has no view of the coordinator's messages. For that reason the tasks a coordinator delegates should be self-contained, with whatever the subagent needs to know stated in the task or available in shared files.